# Questions and Answers on SEP-2148, the MCP Contributor Ladder

**What is SEP-2148?**
It is a Process proposal for the Model Context Protocol (MCP) project, created on 2026-01-15, that defines roles and advancement criteria from first-time contributor through Core Maintainer. It has Final status and is preserved as a historical record, so later changes do not appear in it.

**Was the ladder invented from scratch?**
No. Its authors took Kubernetes community membership structures as the model and adjusted them for what MCP needs and for the stage the project has reached.

**How was it meant to be put into practice?**
The reference implementation lists three changes to follow acceptance:

1. Add the contributor ladder to `docs/community/contributor-ladder.mdx`.
2. Create nomination issue templates in `.github/ISSUE_TEMPLATE/`.
3. Update the format of `MAINTAINERS.md` so that it reflects the distinctions between roles.

**Which nomination checklists did the proposal supply for those templates?**
There are three, covering Member, Maintainer, and Community Moderator.

**Can someone advance before the minimum timeline has passed?**
Only by exception. Core Maintainers have to approve it explicitly, and the rationale has to be documented. A candidate for Maintainer who has been a Member for four months, against the checklist's 6+ months, would need both.